**Finding the right file in the claude-cookbooks knowledge graph guide**

This decision guide covers `capabilities/knowledge_graph`, the directory of Anthropic's claude-cookbooks GitHub repository that holds the guide titled Knowledge Graph Construction with Claude. Its layout is as follows:

```
capabilities/knowledge_graph/
  README.md
  guide.ipynb
  data/
  evaluation/
    README.md
```

*You have unstructured text and want to turn it into a knowledge graph.* A knowledge graph is a network of entities joined by relations, and teaching you to build one with Claude is the purpose of this guide. Open `guide.ipynb`, which is the main tutorial notebook.

*You want to know whether the guide covers your task.* Claude is used here for four classical construction tasks: named entity recognition (spotting named things in text), relation extraction (finding the links between them), entity resolution (matching mentions that refer to the same thing), and entity summarization (describing an entity).

*You need reference data for evaluation.* Look in `data/`. It holds gold-standard triples, meaning reference statements that each join two items by a relation.

*You need a score.* The scripts in `evaluation/` do precision/recall scoring. Precision is the share of extracted results that are correct, while recall is the share of correct results that were extracted.

*You are unsure how to run the evaluation.* Read `evaluation/README.md`. The top-level README of the knowledge graph guide points to that file for the evaluation instructions.